An expired or invalid JWT token, a session name that doesn't match the token, or a token with the wrong role (host or attendee) are the three things to rule out when a Windows app can't join a Zoom Video SDK session. Claude's Zoom plugin, in anthropics/knowledge-work-plugins, prescribes these checks in its Windows troubleshooting guide, which blames a bad token or session name for the failure. The failure in question carries error code 3001, named Session_Join_Failed.